A team building a podcast transcription assistant answers one tool call twice: an acknowledgement at once and the transcript minutes afterward. Their logs label both "tool result", which makes debugging hard.

This pattern is async tools on the Claude Messages API, available with Claude Opus 4.8 and newer, and it has names for the two. The first result of a call is the one in the `user` message directly after the call. A late result is any later result for that same call, identified by the same `tool_use_id`. The acknowledgement, sent with `status: "running"`, is the first result, and the transcript is a late result.

These terms describe position in the conversation only. Whether a result ends the call depends on its `status`, so a late result may still leave the call open. On an older model, a request with a late result returns a 400 error.